The `text` field returned by doc-extract, the extraction skill in Anthropic's Claude for Healthcare plugin, is page-anchored when the input is a paged format. Markers of the form `=== [page N] ===` sit between pages in the extracted text. A companion field, `pages`, appears in the JSON output only when those page markers exist, as in `"pages": 12`.